Calling tools programmatically from inside the sandbox is the capability that `code_execution_20260120` added to code execution on the Claude API. Having the per-cell time limit stated in the tool description is the contribution of `code_execution_20260521`. Further back, support for Bash and for file operations marks `code_execution_20250825`, and a Python-only environment identifies the legacy `code_execution_20250522`. All of these are `type` values of one server tool that runs on Anthropic's infrastructure.